**Q: Beginner here. I want to load a big pile of product manuals into one Claude Haiku 5.5 prompt. Is there a special flag for the large window, and is there a catch?**

No code change is needed. The context window, the token capacity that your prompt has to fit within, is 1M tokens on Claude Haiku 5.5. Claude Haiku 4.5 had 200k.

The catch is price. Long prompts on Claude Haiku 5.5 are billed at higher prices under long context pricing, so check those rates before sending all the manuals on every call. Count the manuals for this model as well, because the same text comes to approximately 30 percent more tokens than on Claude Haiku 4.5.